A safety plan, the short personal guide offered through Claude's crisis support resources, can help anyone. It is especially helpful for people who have experienced thoughts of suicide or self-harm, and it can also serve as preparation in case such thoughts ever come up. The best time to make it is when a person feels a little steadier, so the plan is there to come back to when things get harder. It doesn't replace crisis support; someone in crisis now should contact a helpline at claude.findahelpline.com.